**Q: Draft's finished. Does the Investment Banking plugin's teaser skill say anything about what happens before and after I send it out?**

It gives two instructions. Before distribution, the teaser skill in Anthropic's anthropics/financial-services repository says to always have the client and legal review the teaser, the anonymous one-page summary of the company being sold. A completed draft is therefore not cleared to go to buyers until both have looked at it. As the teaser goes out, the skill says to track who receives it. The reason it gives is that the list of recipients becomes the outreach log for the sale process.